**Audit logs and sensitivity label blocking**

Claude's audit logs record the configuration changes made to sensitivity label blocking, the Enterprise plan beta that keeps Claude from content with chosen Microsoft Purview labels. Connecting or disconnecting a Microsoft Entra tenant is recorded in the organization's audit logs, and so is adding or removing a label. The logs don't include an event for each file or email that was blocked.